The eli5 skill is defined in the file eli5/skills/eli5/SKILL.md, part of the eli5 plugin in the GitHub repository anthropics/claude-plugins-community. It explains a topic as if the reader were a 5-year-old. Its frontmatter, the block of fields at the top of the file, names two situations for using it: the user types /eli5 followed by a topic, or the user asks for a dead-simple picture explainer of how something works.

```
---
name: eli5
description: Explain a topic like I'm a 5 year old. Use when the user types /eli5 <topic> or asks for a dead-simple picture explainer of how something works.
---
```